**Q: If MCP admin tasks go "self-service," doesn't that mean approvals disappear and the infra team decides who gets what?**

No on both counts. The Model Context Protocol (MCP) Infrastructure Working Group counts it as a success when maintainers and contributors can complete routine administrative tasks through self-service workflows, with approvals defined by project governance. Self-service changes how a task gets done, while governance still determines the approvals.

The division of labor is that governance defines who can do what, and the Infrastructure Working Group implements those decisions through standard tools and workflows. Setting governance policy, deciding who holds a role, and changing approval requirements are all outside the group's scope.